# Troubleshooting: a connector fails or is missing in the Claude Office add-ins

These entries apply to Claude for M365 deployed through Amazon Bedrock, Google Cloud Vertex AI, Microsoft Foundry or an LLM gateway. A connector is an MCP server that the add-in calls.

**Symptom: users can't connect to `microsoft365.mcp.claude.com`.**
That address is the Microsoft 365 connector that Anthropic hosts, and the add-ins on a third-party platform don't support it. No setting on your organization's side changes the outcome. Take it out of `mcp_servers`. Claude Desktop is unaffected by the removal, since it reads its own `managedMcpServers` key.

**Symptom: Microsoft 365 entries from the Enterprise Admin Console are absent from the "Connectors" menu.**
This is expected. The add-ins skip the Microsoft 365 entries that the console sets up for Claude Desktop.

**Symptom: your own server works in Claude Desktop or Claude Code but fails in the add-in.**
Those two products don't enforce CORS, the browser's rules for cross-origin requests. See how the server answers the browser's preflight:

```bash
curl -si -X OPTIONS https://mcp.example.com/mcp -H "Origin: https://pivot.claude.ai" -H "Access-Control-Request-Method: POST" -H "Access-Control-Request-Headers: content-type,mcp-protocol-version"
```

Extend `Access-Control-Request-Headers` beyond these two always-sent headers with whichever of `mcp-session-id`, `authorization` and the entry's `headers` names apply. The server fails if the status isn't 2xx, if `Access-Control-Allow-Origin` is neither `https://pivot.claude.ai` nor `*`, or if `Access-Control-Allow-Headers` leaves a requested name uncovered.

**Symptom: the preflight passes and calls still fail.**
The `curl` command exercises the preflight alone. Check that the `POST` responses carry CORS headers too.